A developer who wants a Claude Managed Agents server-side permission decision to reflect their wishes has two places to state them: the text of a `user.message` event, or the description in a `user.define_outcome` event, each sent on the session's primary thread. In a multiagent session (beta), where a coordinator delegates to subagents running in their own threads, these two inputs are the whole of what counts as client intent. The tool permission policy that works this way is `auto`.